**Chaining the parts of a Claude XML agent in LangChain**

Four stages connected by `|` form the XML agent in the Claude Cookbook tutorial of March 14, 2024 (Python, langchain 0.1.11). A dictionary maps the inputs, the prompt receives the tool descriptions, the Claude model `llm` gets stop sequences, and a parser handles the output. This way of composing the agent is LangChain Expression Language (LCEL):

```python
from langchain.agents.output_parsers import XMLAgentOutputParser

def convert_tools(tools):
    return "\n".join([f"{tool.name}: {tool.description}" for tool in tools])

def convert_intermediate_steps(intermediate_steps):
    log = ""
    for action, observation in intermediate_steps:
        log += (
            f"<tool>{action.tool}</tool><tool_input>{action.tool_input}"
            f"</tool_input><observation>{observation}</observation>"
        )
    return log

agent = (
    {
        "input": lambda x: x["input"],
        "chat_history": lambda x: x["chat_history"],
        "agent_scratchpad": lambda x: convert_intermediate_steps(x["intermediate_steps"]),
    }
    | prompt.partial(tools=convert_tools(tools))
    | llm.bind(stop=["</tool_input>", "</final_answer>"])
    | XMLAgentOutputParser()
)
```